**What "Model IDs and versioning" covers**

"Model IDs and versioning," a page in the Claude Platform documentation, explains three related concepts: model IDs, aliases, and pinned snapshots. A model ID is the string that names a model on a given platform; for Claude Opus 5.6 it is `claude-opus-5-6` on the Claude API and `global.anthropic.claude-opus-5-6` on Amazon Bedrock (bedrock-runtime). The page describing how IDs, aliases, and snapshots work is at https://platform.claude.com/docs/en/about-claude/models/model-ids-and-versions.